Automation Anywhere Code is a plugin listed in the Claude marketplace. According to its listing, it builds, runs, tests and maintains Automation Anywhere solutions. The starting input can be a plain-language request or a design document, either a PDD or an SDD. The plugin does this work directly in the user's Automation Anywhere Control Room, which it reaches through the Control Room API.